**The setup token we got belongs to the right Claude Enterprise MCP tunnel, so it's legitimate. I figured we'd hang on to it after the domain correction. Any problem?**

It still has to be revoked. The credential cleanup after a tunnel domain or ID correction always begins with the setup tokens obtained for the correct tunnel, including cases where no other tunnel played any part. Ask an Owner (the Owner or Primary Owner role) to open the correct tunnel's page in claude.ai and revoke each of those tokens under **Setup tokens**. A token that is already revoked can be left as it is. If your install uses Helm, also delete any `tunnel-setup` Secret as part of the same step.